Midway through a rollback, the team behind a warehouse inventory assistant changes its mind. The upgrade problem turned out to be minor, and they would like to keep the new release of self-hosted Claude Managed Agents. On their Docker Compose stack, the backup is already loaded into the second database, the one ending in `_restored`.

They can still turn back, because they haven't swapped the databases. The swap is the later step that gives the restored database the current database's name. Until then, returning to the new release takes two commands.

In the old Compose directory, where the restore work happens, run:

```bash
docker compose down
```

Then, in the new Compose directory, run:

```bash
docker compose up --build -d
```

The team runs both from the terminal it set up for the restore, which is used for every `docker compose` command in the procedure.